**Q: Our platform sits between an external MCP server and a set of downstream agents. I assumed the gateway skill in MCP Connections - Automations.app just plans how to pass everything on the server through to those agents. Is that how it works?**

Not according to the plugin's Claude marketplace listing. The skill, mcp-gateway-mapping, plans how an authorized platform can act as MCP host/client to an external server, and what it presents to downstream agents is limited to "explicitly approved capabilities." The description also says the plan is made without conflating credentials or server roles, so those are kept distinct. For your setup, two qualifiers matter: the platform in the middle is an authorized one, and a capability reaches the agents in the plan when it has been explicitly approved. Automations.app is the plugin's maker.